# Decision guide: plugin, profile or person in an IP practice

This guide covers four situations that a legal operations or IP team may meet when using the IP Counsel Plugin (`ip-legal`), part of Anthropic's claude-for-legal repository.

**Renewal dates need watching while nobody is working a matter.** Rely on `ip-renewal-watcher`, the plugin's scheduled agent. It keeps track of the portfolio register of registrations and brings approaching renewal deadlines to your attention, on the cadence that you set.

**Engineering asks whether an open source component can be used commercially.** Run the license review skill:

```
/ip-legal:oss-review
```

Expect it to flag the obligations that licenses impose and the incompatibilities it finds. Do not treat the result as approval. The skill does not sign off on a commercial-use decision, which legal and engineering reach together.

**An inventor wants patent claims written.** Send this work to a patent prosecution specialist. The plugin excludes claim drafting on purpose. It can be used next to such a specialist, but it is not a replacement for one, and its README describes prosecution with claim strategy as a craft that needs a patent agent or patent attorney.

**The team's position on an issue has changed.** Update the practice profile, the plain-English description of your practice that is kept at this path:

```
~/.claude/plugins/config/claude-for-legal/ip-legal/CLAUDE.md
```

You can pick any of three methods. One is to tell a skill to record the new position, another is to edit that file directly, and the third is to go through setup again, which uses `/ip-legal:cold-start-interview`.